GitHub Actions and GitLab CI/CD serve as alternatives to Claude Code cloud sessions, which require a Claude subscription. On Amazon Bedrock, Google Cloud (Google managed), and Microsoft Foundry, either integration can be used in place of cloud sessions. On Claude Platform on AWS, the alternative is GitLab CI/CD alone, because Claude Code's GitHub Actions integration is not available on that provider.